The real MCP server for an astronomy-club observing planner is still broken on a branch, yet the developer wants to try the Kubernetes plumbing to Claude today with something disposable.

For MCP tunnels on Claude Platform (research preview, access by request), an optional sample server serves as a test target for the Anthropic Helm chart. It is applied to the `mcp-tunnel` namespace as three resources. A ConfigMap named `hello-mcp-src` holds `hello_server.py`. A Deployment named `hello-mcp` uses the `python:3.13-slim` image and runs `pip install --quiet mcp && python /app/hello_server.py`. A Service, also `hello-mcp`, exposes port 9000.

In `values.yaml`, the developer points the routes at that Service:

```yaml
gateway:
  config:
    routes:
      echo: http://hello-mcp:9000
```